**No SDK for my language. What do I send, and what comes back, to stream from Claude?**

*Building a raw HTTP client for the Messages API.*

Add `"stream": true` when you create the Message. Claude's response is then delivered incrementally as server-sent events (SSE). Every event has two parts: an SSE event name and JSON data. The name appears on a line such as `event: message_stop`, and the JSON data includes a `type` field holding the same name. A text update, for instance, looks like this:

```sse
event: content_block_delta
data: {"type": "content_block_delta","index": 0,"delta": {"type": "text_delta", "text": "ello frien"}}
```

New event types may be added over time, so write your client to handle unknown types gracefully.